A desktop client that Devraj maintains draws a form for every prompt a Model Context Protocol (MCP) server offers. One server sends an argument with nothing but `{"name": "code"}`, and his form shows an input box with an empty label above it.

The MCP 2026-07-28 schema covers this case. A `PromptArgument`, the object describing one argument that a prompt accepts, always has a `name`. That field is intended for programmatic or logical use, so it is the identifier his code works with. It also has a second role: past specifications used it as a display name, and it still serves as the display fallback when the optional `title` field isn't present.

Devraj changes his label logic to show `title` when the server supplies one and `name` otherwise. The empty label now reads "code".